**What schema do I write for web fetch?**

*I've defined plenty of custom tools for the Claude API. I can't work out which `input_schema` the fetch tool wants.*

Its declaration looks different. Web fetch is a server tool, run by Anthropic, and you declare it with a versioned `type` and a `name`. A user-defined client tool, which your code runs, takes `name`, `description` and `input_schema`. One `tools` array can hold both, as in this Python example:

```python
tools = [
    {"type": "web_fetch_20250910", "name": "web_fetch", "max_uses": 5},
    {
        "name": "run_command",
        "description": "Run a shell command on this computer and return its output.",
        "input_schema": {
            "type": "object",
            "properties": {
                "command": {"type": "string", "description": "The command to run"}
            },
            "required": ["command"],
        },
    },
]
```

With both enabled, Claude can call them in the same group of parallel tool calls, so handle that mixed response.